**After a timeout or `5xx` while creating a bundle**

A script that asks for a new Claude Tag bundle and gets a timeout or a `5xx` error should hold off on resending. The right order is to pause for a minute, list the organization's bundles, and then decide whether to repeat the call. A blind retry risks a duplicate, because two bundles are allowed to have the same name. The advice applies to the create-bundle request, `POST /v1/organizations/claude_tag/bundles`, in the Claude Tag API, which is in beta on the Claude Enterprise plan.